`ant auth login` is the Anthropic CLI command for signing in, and the profile it produces counts as a credential for the Anthropic Java SDK. After signing in, a developer can build a client with `AnthropicOkHttpClient.fromEnv()` and pass no key. The login profile is one of three accepted sources. The other two are environment variables, `ANTHROPIC_API_KEY` and `ANTHROPIC_AUTH_TOKEN`.

```java
import com.anthropic.client.okhttp.AnthropicOkHttpClient;

var client = AnthropicOkHttpClient.fromEnv();
```